A consultancy's operations manager, Keisha, keeps one claude.ai Project per client and wants usage totals for each. She has been asking consultants to estimate their share.

On a Claude Enterprise organization, the Claude API's Get Token Usage By Dimension endpoint (beta; `read:analytics` or Admin API key) can report this directly:

```
GET /v1/organizations/analytics/usage?starting_at=2026-03-01T00:00:00Z&group_by[]=claude_project_id
```

The value in `group.claude_project_id` is the Project ID, for example `claude_proj_...` or `chan_...`. It is never the Project name, so Keisha needs her own lookup from IDs to client names.

Two limits apply. The dimension is for Claude Enterprise organizations only, and where an organization can't use it, a request that groups or filters by it gets a 400. Grouping by it also cannot be combined with `group_by[]=rbac_group_id` or the `rbac_group_ids[]` filter, which break out or select usage by RBAC group (team).